**Q: Which TRES Finance transaction export has the most detail?**

Cost Breakdown Raw Transactions, API type `COST_BREAKDOWN_RAW_TRANSACTIONS`, is the deepest transaction export according to the TRES Finance report catalog. It has one tab, raw_data. The report includes everything in the Realized Gains & Losses report and adds five columns about lots: COGS Lot Date, COGS Lot Price, COGS Lot Quantity, COGS Lot Wallet and COGS Lot TX Hash. COGS stands for cost of goods sold. Realized Gains & Losses is the same data minus this lot detail.